At month end, a finance analyst at a manufacturing firm notices that Anthropic's bill arrived as an invoice to be paid instead of an automatic charge. Nobody on her team remembers switching anything, and she wants to find out when the change happened and who made it.

The Compliance API activity feed has a record for this. The `invoice_collection_method_updated` activity is written when the invoice collection method is changed:

```
GET /v1/compliance/activities?activity_types[]=invoice_collection_method_updated
```

Its `new_collection_method` field gives the method in effect after the change, for example `charge_automatically` or `send_invoice`. The field is optional and nullable, so a record may lack a value. The required `actor` field shows who or what performed the change, and the optional `created_at` field carries its timestamp.